The `cold-start-interview` skill of the litigation-legal plugin, in Anthropic's claude-for-legal repository, names the parts of the practice profile (the configuration file it writes during setup) that users adjust most, by role. For in-house counsel, it points to the severity × likelihood thresholds and the outside counsel bench. For firm associates, it points to the case theory, especially the pivot fact, and to the house brief style extracted from the seed brief, the sample brief supplied during setup. The skill adds: "When an output feels off, the fix is usually here."